The SAST Evaluation Tool in Anthropic's anthropics/claude-code-security-review repository relies on git worktrees for efficient repository management. It first clones the target repository once to serve as a base. For every pull request (PR) evaluation it then creates a lightweight worktree, and the SAST (Static Application Security Testing) audit runs inside that PR-specific worktree. Cleanup of the worktrees is handled automatically by the tool.